Something Claude adds during design has to be recorded in the teacher plan and in the content file `differentiation.json` first, because student-facing material absent from that file has no place on a page. Decoration is the exception. The plan in turn names whatever a worksheet uses, and any number line it discusses must be visible either in the Claude Doc or on Teacher figures, the Design canvas page for projected graphics. These consistency rules are set by the `k12-lesson-differentiation` skill in the anthropics/k12-teacher-skills repository.